# Troubleshooting memory and context loss in long-running Claude API agents

These entries apply to agents that use the memory tool (`memory_20250818`, which stores notes in `/memories` across sessions), tool-result clearing (`clear_tool_uses_20250919`) or compaction (`compact_20260112`). A Claude Cookbook example from March 20, 2026 ran the three together with the betas `context-management-2025-06-27` and `compact-2026-01-12`.

**The agent loses track of a note it just saved.**
Check whether clearing is removing memory operations along with other old tool results. Set `"exclude_tools": ["memory"]` in the clearing edit so that memory reads and writes stay in context. The memory tool's documentation advises this whenever clearing and memory are layered.

**Memory files hold raw source text or off-topic material.**
Add topical guidance to the system prompt, such as "Only write down information relevant to <topic> in your memory system." A research agent can be told to "save comparative findings and key figures, not raw document contents."

**`/memories` fills with notes that partly repeat each other.**
An organizing instruction is worth trying: "when editing your memory folder, always try to keep its content up-to-date, coherent and organized. You can rename or delete files that are no longer relevant. Do not create new files unless necessary." Its purpose is to keep overlapping files from accumulating from one session to the next.

**A small detail from earlier in the conversation is missing after compaction.**
This is the known trade-off. Compaction works on the entire conversation in the current window and handles all in-session growth by turning verbatim text into a summary, in which obscure specifics may be lost. Compaction accepts custom instructions, and its trigger threshold can be adjusted, so the default behavior can be tuned to the agent's work.